Tournament judges for a trading card game consult a rules assistant. The card database holds thousands of entries and the rulings archive is long, so the developer has been shipping a trimmed summary that often lacks the card in dispute.

Packaging everything as an Agent Skill removes the reason to trim. A Skill is a folder with a `SKILL.md` instruction file and bundled resources. Reference files, data and documentation in it consume no context tokens until Claude reads them. A utility script run through bash costs tokens only for its output, since its source isn't loaded. Authors are therefore encouraged to bundle comprehensive material: complete API docs, extensive examples, large datasets.

The developer includes the whole database and archive, then writes a lookup script that prints one card's entry. `SKILL.md` itself should stay concise, because once loaded it competes with the conversation for context.